**Q: I assumed a Cowork project's memory is completely walled off from everything else in my account. Correct?**

Only partly. Memory is enabled for Claude Cowork projects, so Claude can remember context from tasks you ran in a project and use it in later tasks in that same project. Between projects there is a wall: what Claude learns in one doesn't carry over to another.

Your chats outside of projects are a different matter, because a project does share memory with them. To make a project's memory fully separate, open the project's page, find Memory, and turn off "Use account memory."